**Tracking and restricting plugins across a Claude Code deployment**

Session content can leave a machine through a Claude Code plugin, so plugins need both an audit trail and a set of limits. The audit trail comes from OpenTelemetry, where the events to collect are `plugin_loaded` and `plugin_installed`. The limits come from managed settings, where four keys apply to this path: `syncClaudeAiSkills`, `syncClaudeAiPlugins`, `disableSideloadFlags` and `strictKnownMarketplaces`.